**Q: I've been looking at that monthly summary of how I use Claude on my laptop. Can I see it on my phone too?**

Yes. Anthropic announced in its Claude changelog that the monthly recap, the feature that shows how you work with Claude each month, became generally available and could be opened in the Claude iPhone and Android apps as well as on the web. Anthropic added one caveat in that announcement: the recap was still rolling out, so it might not yet be on every account. An account that doesn't show the recap may be one the rollout hasn't reached. The recap also depends on the plan. It is offered on Free, Pro, Max, and Ultra plans with memory turned on.